**Q: What caps how much text Claude Code gets from one file read, and can I change it?**

A token limit. Each call to Claude Code's Read tool returns content up to that limit, and you change it by setting the `CLAUDE_CODE_FILE_READ_MAX_OUTPUT_TOKENS` variable.

A text file that exceeds the limit isn't out of reach. Claude reads it in pages, using Read's `offset` and `limit` parameters to request one portion per call. A long log file, for example, gets read across several Read calls instead of one. Set the variable when you want a different amount per call, and leave it alone if paged reading works for you.